**Step 5 of the clinical-trial-protocol skill**

Step 5 is the last step in the full workflow of the clinical-trial-protocol skill in Anthropic's anthropics/healthcare repository. It follows the instructions in `references/05-concatenate-protocol.md` to concatenate all section files into the final protocol document, delivered as `waypoints/protocol_complete.md`. A user who exits after Step 4 keeps the saved sections and sees: "✓ Protocol sections saved. You can resume with Step 5 anytime to concatenate."